Thinking that happens more often than a developer would like can be reined in by prompt on Claude Opus 4.8. Useful guidance tells the model that thinking adds latency, that it belongs only where it meaningfully improves answer quality (typically multistep reasoning), and that a direct response is right when in doubt. Frequent thinking can occur with large or complex system prompts. This steering applies to adaptive thinking, set with `thinking: {type: "adaptive"}`, and its effect on performance should be measured.